`POST /v1/agents/{id}`, the update call in Claude Managed Agents, is the right choice when an agent remains conceptually the same and only its behavior is tweaked, for example with a better prompt or an extra tool. A different persona or purpose calls for creating a new agent with `POST /v1/agents`. One rule of thumb settles most cases: if the result would carry the same `name`, update the existing agent.